The Wix listing in the Claude marketplace closes its description with a claim about speed and range: "From a landing page to a full online business, Wix gets you online in minutes and helps you grow." The statement is the listing's own claim. It covers projects as small as a landing page and as large as a complete online business.